**Changing where Claude Code keeps its internal temp files**

Some environments have their own requirements for which directory holds temporary files. Claude Code creates internal temp files, and on January 12, 2026, version 2.1.5 gave users a way to point those files at a different temp directory. The override is made through an environment variable, and its name is `CLAUDE_CODE_TMPDIR`.

```
CLAUDE_CODE_TMPDIR
```